**Can Claude's citations tell me where on a PDF page a quote sits? I want to draw a highlight box over it.**

Not directly. When you enable citations on a PDF document in the Claude API, each citation gives you page numbers and the quoted text, but no position within the page. You locate the passage yourself by matching the citation's `cited_text` field against the contents of the cited pages with a third-party library.

The Claude Cookbook's Citations notebook does this in Python with PyMuPDF, which installs as `pymupdf` and imports under a different name:

```python
%pip install anthropic pymupdf --quiet
```

```python
import fitz  # PyMuPDF
```

It searches each cited page for the quoted text, adds a highlight annotation to every match, and saves the result as a new annotated PDF.